**The company proxy rejects a perfectly good token**

A backend developer was given a bearer token for her company's LLM proxy. She put it in `ANTHROPIC_API_KEY`, and the proxy turns away every request from Claude Code.

The token is travelling in the wrong header. Claude Code sends its two credential variables differently:

| Variable | Header | Use |
| :- | :- | :- |
| `ANTHROPIC_AUTH_TOKEN` | `Authorization: Bearer` | An LLM gateway or proxy that authenticates with bearer tokens rather than Anthropic API keys |
| `ANTHROPIC_API_KEY` | `X-Api-Key` | Direct Anthropic API access with a key from the Claude Console |

She moves the value to the variable that matches the proxy:

```bash
unset ANTHROPIC_API_KEY
export ANTHROPIC_AUTH_TOKEN="token-from-the-proxy-team"
```

`ANTHROPIC_BASE_URL` is the variable that routes requests to a custom endpoint such as the proxy. If both credential variables are set, `ANTHROPIC_AUTH_TOKEN` ranks higher than `ANTHROPIC_API_KEY`.